An administrator who holds an Amazon Bedrock API key, for instance for a single-team proof of concept, has two values to enter in the **Bedrock credentials** card of Claude Desktop on 3P (third-party inference). The key goes in **AWS bearer token**, and a region like `us-west-2` goes in **AWS region**. The base URL and service tier fields can stay empty, and no profile or SSO fields are shown. This layout belongs to bearer token authentication, whose **Credential kind** is **Static API key**.